Marisol runs a flower shop and wants help with customer emails, payment reminders and social posts. Her worry is that each message will sound as if a different stranger wrote it.

Anthropic's Small Business plugin, in the knowledge-work-plugins GitHub repository, addresses this with one shared file: `small-business/shared/voice-profile.md`. The plugin gives Claude 44 skills spanning finance, sales, marketing, operations and hiring, and the ones that write in the owner's name all draw on this file. It stores a voice profile, which is a record of how the owner writes.

The voice is learned once, from real samples of the owner's writing, and then reused. For Marisol, a caption from `social-content-engine` and a reminder from `invoice-chase` would both be written from the same stored description of her greeting, sign-off, sentence length and characteristic phrases.